**Heard that per-message effort fixes the cache problem everywhere on Claude. Can I roll it out across all our models without looking?**

Look first, because the benefit is conditional. On the Claude Messages API, the per-message form of effort is the option that keeps the prompt cache when effort changes mid-conversation, but it does so only on the models and `thinking` settings that accept it.

The problem it addresses is real: changing the top-level effort during a conversation can invalidate all or part of the cache, since top-level effort shapes the rendered prompt. For each model and `thinking` configuration you run, confirm that per-message effort is accepted. Afterward, verify that `cache_read_input_tokens` is still nonzero in responses, since cache invalidation is usually silent.